**Planning the way back**

An engineering manager is writing the rollout plan for routing his organization's Claude Code self-hosted runners through the self-hosted Agent Proxy (public beta). His draft has no step for undoing the change, and a few runners won't be switched over on the first day.

The runner egress rule limits what runners can reach, so the plan should keep a quick way to reopen direct access to the Anthropic API. That serves runners that register directly, and it serves a rollback of the proxy. On Kubernetes it is the `claude-runner-direct-api` policy, and on a Linux VM it is the `direct_api` set in the nftables rule.

The opening has a cost: while it is in place, sessions can reach the Anthropic API directly too. His plan therefore closes it once every runner it covers registers through the proxy and passes the token check.